**Q: I stuck `progressToken` into the `arguments` of my MCP tool call. Right spot?**

No. With Model Context Protocol (MCP) version 2026-07-28, the progress token of a `tools/call` request belongs in `params._meta` under the key `progressToken`. It sits beside the `io.modelcontextprotocol/protocolVersion`, `io.modelcontextprotocol/clientInfo` and `io.modelcontextprotocol/clientCapabilities` keys. The `arguments` object is for the tool's own arguments. These `params` show the placement:

```json
{
  "_meta": {
    "io.modelcontextprotocol/protocolVersion": "2026-07-28",
    "io.modelcontextprotocol/clientInfo": {
      "name": "ExampleClient",
      "version": "1.0.0"
    },
    "io.modelcontextprotocol/clientCapabilities": {},
    "progressToken": "oivaizmir"
  },
  "name": "build_simulation",
  "arguments": {
    "city": "Micropolis"
  }
}
```

The token `"oivaizmir"` travels as request metadata here, and `arguments` holds only the `city` value meant for the `build_simulation` tool.